**Q: Which value goes into `CMA_SANDBOX_WORKSPACE_KEEP` once a rollback is behind us? It's at `0` now on our Docker Compose install of self-hosted Claude Managed Agents.**

That depends on what the `.env` held before the rollback. If the variable had a value, set it back to the one you wrote down. If you added the line only to turn idle cleanup off, delete the line; the default limit is 7 days. Make the edit in the `.env` of the release that is running.

First confirm that you're not on 0.17.x or earlier and that your usual limit has passed since any restore. Then copy the session files you want, because sessions past the limit can lose `/workspace` files within minutes. Once no session is running, apply the change with `docker compose up --build -d`.